**Checking whether a Claude Code setup supports the Monitor tool**

Monitor is the Claude Code tool that lets Claude wait on a build or a deploy and react as soon as something happens, rather than sleeping and coming back to check. Anthropic's changelog announced wider support for it. The questions below help a team work out whether its setup is covered by that announcement.

1. **Which version of Claude Code is installed?** The expanded support requires Claude Code 2.1.310 or later. A team on an earlier version needs to update to get it.

2. **Does the setup run on a cloud platform?** Amazon Bedrock, Google Cloud, and Microsoft Foundry are the three that the announcement names. On each of them, both the Monitor tool and plugin monitors work from version 2.1.310 onward.

3. **Is telemetry switched off, or is nonessential traffic disabled?** Neither setting stops the feature in Claude Code 2.1.310 or later. The Monitor tool and plugin monitors work in both cases.

As an example, consider an engineer who uses Claude Code 2.1.310 through Microsoft Foundry and asks Claude to wait for a build. The version meets the minimum and the platform is one of the three named, so Monitor is supported and Claude can respond when the build reports something. A colleague on the same version who has disabled nonessential traffic can use Monitor as well.